**What a non-fork subagent receives (Claude Agent SDK)**

A non-fork subagent is one that starts fresh instead of copying the parent conversation. Its context contains:

- its own system prompt, from `AgentDefinition.prompt`
- the prompt passed to the Agent tool
- the project CLAUDE.md loaded via `settingSources`, unless the agent sets `omitClaudeMd`
- tool definitions, either inherited from the parent or limited to the subset in `tools`, and filtered for background runs
- the main session's extended thinking configuration